**The browser use tool (`browser_toolset_20260801`)**

`browser_toolset_20260801` is the browser use tool, launched on August 19, 2026. It is a client toolset for driving a browser that your application hosts. Its working area is a browser viewport rather than a whole desktop, and it reads the page itself: the accessibility tree, elements, forms, and tabs. On top of screenshot-and-click control, it adds element references, form input, tab management, download reporting, and opt-in file upload.